**Q: I'm new to managing Anthropic resources with Terraform. Is there a way to read back the webhook endpoints that already exist?**

Yes. The Anthropic Terraform provider, installed from the source address `anthropics/anthropic`, includes a data source named `anthropic_beta_organization_webhooks`. It returns webhook endpoints in `items`, a read-only attribute of type Attributes List, with one entry for each endpoint. All of its arguments are optional, so an empty block is enough:

```hcl
data "anthropic_beta_organization_webhooks" "all" {}
```

The provider is in public beta, and Anthropic warns that continued development may bring breaking changes that require updates to your configuration. `anthropics/anthropic` is the only official source address. A provider runs with access to your Anthropic credentials, and one installed from any other address could read them.